**Our gateway sends one request format to several Claude models. Some callers end `messages` with an `assistant` message. Can the gateway pass that through to any model?**

It can't, so check the target model first. On the Claude Messages API, an `assistant` message in the last position of `messages` is a prefill: text that Claude continues. Support splits into two groups:

- Claude 4.5 and earlier models accept a prefill, unless the model is retired on the platform being called. Every request to a retired model fails.
- All other models, Claude Opus 5.6 among them, reject a prefill with a 400 error.

For the second group, have callers end `messages` with a `user` message and put their format instructions in the `system` field.